**Q: A coworker mentioned an Anthropic plugin for dealing with old codebases. What is it, and what do I actually get from it?**

That is Code Modernization (`code-modernization`), a Claude Code plugin in Anthropic's `claude-plugins-official` marketplace. You point Claude at a legacy codebase, and the plugin is designed to give you four things:

1. An understanding of what the code is and what it does.
2. A plan that you approve.
3. The modernized code.
4. Proof that the new code behaves like the old.

The proof is a separate step that runs after the build. The command `modernize-verify` re-checks the result independently and gives one verdict for each module.